Interactive diff viewing and selection context sharing with Claude Code are available to developers who use PyCharm, WebStorm, IntelliJ IDEA, or another JetBrains IDE. Setting this up involves two separate installs and one restart. The Claude Code CLI must be installed on its own, and a plugin must be added from the JetBrains Marketplace, followed by restarting the IDE. That plugin is the Claude Code plugin for JetBrains.